Only one MCP (Model Context Protocol) event delivery mode has the server send requests out to a URL that the client chose: webhook, where the server POSTs to a registered callback. That is why concerns like DNS rebinding or reflection attacks attach to webhooks and not to poll (`events/poll`) or push (`events/stream`). A server using only poll or push still has to handle untrusted payloads and authorization, which affect every mode. This split is the basis of the threat model in SEP-3415, the Events extension (created 2026-10-05).